**Does the Google-managed option lose token counting?**

*My understanding was that only the Anthropic-managed flavor of Claude on Google Cloud lets you check prompt size in advance. We're on the Google-managed one.*

That understanding is mistaken. Claude Models on Google Cloud (Google managed) supports token counting for the Messages API on all models, and so does Claude Models on Google Cloud (Anthropic managed). Neither offering has a shortened model list.

Token counting determines how many input tokens a message contains before you send it to Claude, which helps with managing rate limits and costs, routing between models, and fitting a prompt to a target length. Treat the number as an estimate, since the tokens actually used when creating the message might differ by a small amount.